**Cargo and MCPB: two paths for Rust servers in the MCP Registry**

Cargo (`registryType: cargo`) and MCPB (`registryType: mcpb`) are the two first-class ways to distribute a Rust MCP server through the MCP Registry, which is in preview. Cargo ships source through crates.io, while MCPB ships a prebuilt binary through GitHub or GitLab Releases. The registry supports both and leaves the decision to the author. Native Cargo support was added with a specific aim: Rust authors who prefer source distribution should not be pushed into packaging binaries as MCPB.